Tomás runs tooling for a game studio. Design notes live in a Python dictionary named `docs` on his MCP (Model Context Protocol) server. He wants clients to retrieve any one note by name, and he wants a mistyped name to produce a clear error.

The fit is a templated resource, an MCP resource whose URI contains a parameter. In the MCP Python SDK he writes:

```python
@mcp.resource(
    "docs://documents/{doc_id}",
    mime_type="text/plain"
)
def fetch_doc(doc_id: str) -> str:
    if doc_id not in docs:
        raise ValueError(f"Doc with id {doc_id} not found")
    return docs[doc_id]
```

The SDK hands the `{doc_id}` portion of the URI to `fetch_doc`. An unknown ID raises a `ValueError` naming the missing document; a known one returns its contents, marked as `text/plain`.